**Retries and scope of a skills-refresh bootstrap call**

The skills-refresh bootstrap call, which Claude for M365 (the Claude Office add-ins on third-party platform deployments) makes on user actions such as New chat or opening a skills list, is retried up to three times when the endpoint can't be reached or returns a 5xx, 408, 425, or 429 status. Skill file downloads get no retries. From this call's response the add-in reads only the `skills` array and applies no token or other setting, so keep tokens from earlier calls valid until they expire.